**Pre-flight checklist: what to capture before a plugin upload**

Finding out whether a failed upload to the Claude Plugins API was stored depends on information that is easiest to collect before the request goes out. Prepare these items for Create a plugin and Create a version calls.

- [ ] **The current `latest_version_id` (Create a version).** After a failure, you list the plugin's versions and look only at those newer than this ID. Without it, you look at the versions created since your first attempt.
- [ ] **The time of the first attempt.** After a resent Create a plugin request returns `409 plugin_name_taken`, you compare this time with the `created_at` of the plugin that `details.plugin_id` names. Your machine and the server can disagree about the time, so leave room for that difference.
- [ ] **Your key's `api_key_id`.** A plugin or version is yours when its `created_by` is an `api_actor` carrying that ID. Read it from any earlier upload made with the same key.
- [ ] **A `release_notes` value unique to this build.** You compare it with the stored version when the ID is unknown or several runs use one key. A plugin is judged by the notes on the version that its `latest_version_id` points to.
- [ ] **A backoff schedule and an attempt limit.** Wait with backoff between uploads. The limit is yours to choose.
- [ ] **A log of each `request_id`.** On reaching the limit, stop uploading and give support the `request_id`.
- [ ] **Key scopes.** The checks are reads, so the key needs a read scope as well as `write:plugins`.